The day a pharmacy-locator site switched to a newer Claude model, its "open directions" button stopped working for some towns. The JavaScript backend uses tool use on the Claude API, where Claude sends JSON input to a function that the developer defined. The handler compared that input, as text, against a saved string for each town.

When string comparison on tool inputs starts failing with a newer model, the cause is that Unicode and forward-slash escaping differs between model versions. The town name is unchanged, but its serialized spelling may no longer match. The fix is to parse first, with `JSON.parse()` in JavaScript or `json.loads()` in Python, and then compare fields:

```javascript
const raw = '{"town": "M\\u00e1laga"}';
const input = JSON.parse(raw);
input.town === "Málaga"; // true
```

Raw string matching on serialized input should be removed everywhere else in the handler as well.